"Who has access" is the setting in a Claude artifact's Share menu that determines who else can open the artifact. On Pro, Max, and Ultra plans it offers two choices: "Only you" and "Anyone with the link." Neither choice names particular people. To give specific individuals access on these plans, you invite them by email, a feature that is in beta.